A publisher's editors send artifact invitations to freelance illustrators, then email them days later to ask whether they ever got in. Dev, the developer who builds the publisher's internal tools, wants a board that shows which invitations were taken up. The activity he needs from the Claude Compliance API is `claude_artifact_invite_accepted`. It means that a person outside the organization signed in with a verified account, accepted the invitation to an artifact, and can now open it.

```
GET /v1/compliance/activities?activity_types[]=claude_artifact_invite_accepted
```

To tell who accepted, Dev reads `invitee_user_id`, the field that identifies that person. The activity is recorded in the artifact owner's organization, which here is the publisher, since its editors own the artifacts.